A university lab inherited an old script that labels survey answers with Claude. It builds each prompt as one long string, using constants from the SDK to mark the human and assistant turns. When a research assistant upgraded the Anthropic Python SDK from 0.x to v1, the constants and the method the script called were both gone.

The script relied on the legacy Text Completions API, which v1 removed. That covers `client.completions.create()` (the `/v1/complete` endpoint), the types `Completion` and `CompletionCreateParams`, and the prompt constants `anthropic.HUMAN_PROMPT` and `anthropic.AI_PROMPT`. The constants have no replacement.

The right tool is the Messages API, which serves every current model and has been the recommended interface since 2023. The assistant rewrites each call to use `client.messages.create(...)` and deletes the imports of the removed types and constants.